When a Claude Enterprise member asks for a higher spend limit and the increase request is approved automatically, the member's per-user limit receives a raise that is meant to be undone. Anthropic performs the revert at some point after the raise's `expires_at`; setting the limit to a different amount before then prevents it. In the Claude platform's organization API, this kind of raise is represented by a `SpendLimitAutoRaise` object.